A member working with Claude Science (beta) in a Cowork task may look for saved API keys or an editable plan and find neither. This is expected in the Cowork-only setup, one of whose trade-offs is leaving out both features. A Team or Enterprise organization that needs them for its researchers has to use the recommended configuration that includes them, **Chat and Cowork unified**.